**What the advisor model receives as context**

In the Claude Messages API advisor tool (`advisor_20260301`, beta), the advisor is the higher-intelligence model that the executor, the model doing the task, consults for guidance. The advisor receives both your system prompt and your user messages as quoted context about the executor's task. As a result, it follows instructions that address it directly much more reliably than third-person descriptions of how it should behave. A line that opens with "Advisor:" is an example of direct address.